Mid-conversation system messages on the Claude API change Claude's instructions without re-rendering the top-level `system` prompt. Such a message has system-prompt authority and becomes part of the record that later thinking blocks are checked against, so on models with preserved thinking it invalidates nothing. It follows a user message (or an assistant message ending in a server-tool result):

```json
{"role": "system", "content": "Answer in French from now on."}
```

On Claude Fable 5.2 this plain form needs no beta. Only `clear_at` and the tool-change blocks, `tool_addition` and `tool_removal`, require one.